**Canva plugin for Claude: how many skills, and what do they cover?**

Six. The Canva plugin, which links Claude to Canva's MCP server, bundles these specialized skills:

1. Editing existing designs.
2. Resizing designs for social platforms (Facebook, Instagram and LinkedIn).
3. Bulk-creating designs from spreadsheet data, which requires a Canva Enterprise plan.
4. Running brand-kit compliance checks on colors, fonts and logo usage.
5. Giving structured design feedback.
6. Automatically implementing comment feedback left on your designs.

Using them depends on connecting to the Canva MCP server, which the plugin requires.